**Forum answer: "Should my coding agent escape everything it shows Claude?"**

*The question.* A developer runs a coding agent on the Claude API. An async tool runs a check, and its result can arrive much later than the call. Meanwhile the agent reads source files, fetches web pages and forwards messages from an outside contractor. Which of these need escaping?

*The answer.* Sort the text by how Claude uses it.

For fetched pages, replace `<` with `&lt;` and `>` with `&gt;` before the text goes into a tool result. Have your code add, in that same result, a line saying where the text came from. A page is outside your control, just like a ticket, an email or a build log, and an attacker who can influence it might plant instructions meant to redirect Claude. This is indirect prompt injection. It is possible with any tool, and async tools raise the chance that planted text is taken for a tool's result, since the real result comes so much later.

For source files that Claude edits, skip the escaping. Claude must see that text exactly.

The contractor's messages reach Claude by a different route, a `user` message. During a running call, Claude sometimes mistakes such text for that call's result, and sending your real results only in `tool_result` blocks does not rule this out. A log pasted by your user carries the same risk. When your application relays the contractor's text, let code state its origin, and do not send it alone as a `user` message.

Escaping and labels lower the risk without removing it. If a deploy depends on the check passing, enforce that in your own code instead of depending on how Claude reads any of this text.